**Q: How many people actually hold a Claude certification? I saw a figure of 400,000 somewhere and assumed that was the count.**

A: The 400,000 figure counts training, not certification. Anthropic reported on July 23, 2026 that more than 400,000 people had completed Claude training that year through Anthropic Partner Academy, its free training platform for partners. The certification number was smaller: more than 36,000 consultants, across more than 1,300 organizations, had received Claude certification since the launch in March 2026. Completing training and being certified are separate things in Anthropic's program, since Claude certifications are granted through supervised, identity-verified exams. Both figures are Anthropic's own and reflect the position on that date.